When a passage is truly out of a student's reach, perhaps due to language status, Anthropic's `k12-lesson-differentiation` skill does not answer with shorter or simpler text. The problem is noted in the teacher plan as an ELD (English language development) consideration kept apart from the standard tiers. Writing tasks are handled in a similar way: one prompt serves every tier by default, with room to adjust only structural support or how many examples are required. Both provisions come from the skill's ELA rule R6, Invisible modifications.